**Q: Someone told me the LogMeIn Resolve connector for Claude can write up a fix as a Knowledge Base article after we close an issue. Is that true?**

That matches what its listing in the Claude marketplace says. The connector can turn a resolved issue into a Knowledge Base article "while the detail is still fresh." Its Knowledge Base tools, which carry `kb` in their names, include three for creating and three for deleting:

```
create_kb_document
create_kb_draft
create_kb_folder
delete_kb_document
delete_kb_draft
delete_kb_folder
```

The names cover documents, drafts and folders. According to the listing, create actions are for the user to approve, and the connector stays within the signed-in technician's existing Resolve permissions.